# Memo: one SDK bump, three repositories, three ways to write it

**To:** owners of the chatbot, the batch tagger and the docs indexer
**Subject:** moving to the `anthropic` Python SDK 1.x

Each of our repositories pins dependencies differently, and each keeps its habit. The `anthropic` requirement has to be rewritten before 1.x can be installed, and the new line should follow the style that the file already uses.

| Repository | Habit | New requirement | Lockfile command |
|---|---|---|---|
| Chatbot | version ranges | `anthropic>=1,<2` | `uv lock` |
| Batch tagger | Poetry, compatible releases | `^1.0` | `poetry lock` |
| Docs indexer | exact pins | `anthropic==<latest 1.x>` | `pip-compile` |

A compatible-release pin outside Poetry is written `anthropic~=1.0`, and a Pipenv project refreshes its lock with `pipenv lock`. In every case the lockfile is regenerated with the tool that the project already uses. For the exact pin, `pip index versions anthropic` shows which 1.x release is the newest.

The batch tagger installs `anthropic[vertex]`. Leave the extra in place: `[vertex]`, `[bedrock]` and `[aiohttp]` carry over to 1.x without change.

One decision belongs to the docs indexer's owners. Its image is `python:3.9`, and 1.x needs Python 3.10 or later. On 3.9, `pip` goes on resolving the last 0.x release, so the indexer keeps working as it does today until the team chooses to move. Please send the floor bump as a separate change so that it gets its own review. Besides the base image, look for 3.9 in `requires-python = ">=3.9"`, the trove classifiers, the CI matrix and any tox or nox environments.